**The per-task limit on Run now, API fires and one-off reruns**

**Run now**, API fires (HTTP POST calls to a task's endpoint), and setting a one-off task to run again share a single count for each Claude Code cloud scheduled task. The limit is 30 per hour per task. Over the limit, the action fails until the limit resets, and there is no overage. Cloud scheduled tasks, formerly routines, are in research preview, and their limits may change.